"Why can't I even see which cases we have open?" asks the backend lead of a meal-kit company's support bot. Her first call to fetch the list came back 403. A colleague trying from his own machine got a 404, and they are now debating which of the two errors to chase.

For the Safety Cases API, the two errors lead to the same place. When a request to list Safety Cases returns a 401, a 403, or a 404, the fix is to compare your setup with the API's access setup, titled "Get access", and to check it against each step. The pair should therefore stop treating the status codes as separate puzzles. They walk through the access steps one at a time, correct whichever step their setup doesn't satisfy, and send the list request again.